`claude_code_review_repository_removed` appears in the Claude Compliance API activity feed (`GET /v1/compliance/activities`) when a repository is removed from the org-level Claude Code Review configuration. Its `config_id` is the ID of the repository configuration that was deleted. The `repo_name` and `repo_owner` fields hold the repository's name and owner as they stood at deletion time. All three fields are strings.